**Q: I'm building my first MCP App for Claude and our brand is bright purple. Can I just paint the whole thing in our colors?**

Only partly. An MCP App is an interactive interface that appears within Claude's conversational flow, and the design guidelines ask that its structure come from the host's color tokens, which are style variables that the Claude client passes to your app. Backgrounds, text, borders, and icons should all draw on those tokens. Your purple is welcome for accents and for identity, but the core UI should stay on the palette that the host provides. The host's tokens also adapt to light and dark mode automatically, so building the structure on them keeps your app working in both themes.